**Q: How does a HubSpot product team stop people and AI agents from redoing the same research in Claude Cowork?**

Staff Product Manager Sejal Parikh described a team-level context repository, a single place where her HubSpot team keeps customer insights, decisions, data analysis, RFCs, and key Slack threads. Any team member, or any agent, can pull from that same material instead of repeating the research. Parikh also offered advice for working in Claude Cowork: run agents in parallel for the heavy lifting. She gave two reasons. It saves time, and it keeps your own context window clean, the context window being the working material held in your session.